Some old Anthropic access events have no log position, and a developer at a photo printing service wonders whether to alert on them. She also wants to know what counts as a suspicious change on a repeat read.

With the Access Transparency transparency log (beta, Compliance API), the position is the event's `transparency_log_leaf_index`. Events served without an index on your first run are pre-log history. After that, apply these rules:

- An event you verified must come back with the same index and the same leaf bytes (its canonical log entry).
- No event may lose the index it had.
- While you are enrolled, no event may newly appear without one.

Coverage is limited to what a run reads. Re-reading only recent events re-checks only those, so to re-check older ones, verify the copies you saved again.